Ahmed, a QA engineer at a logistics company, wants Claude to know which command checks which part of the system, and also how his team likes to go about routine development tasks.

The claude-md-improver skill, part of the claude-md-management plugin in Anthropic's claude-plugins-official repository, splits these into two sections of a CLAUDE.md file, the project memory file for Claude. Testing documents the testing approach and commands. Each test command appears with what it tests, alongside testing conventions or patterns:

```markdown
## Testing

- `<test command>` - <what it tests>
- <testing convention or pattern>
```

Workflow documents development workflow patterns, such as when to do something and the preferred approach for a task:

```markdown
## Workflow

- <when to do X>
- <preferred approach for Y>
```

Ahmed puts each real test command and its scope under Testing. The team's habits about timing and preferred methods go under Workflow.